Returning the output of a host-executed call to an agent in Claude Managed Agents requires linking it to the agent's request. The link is `custom_tool_use_id`, set to the requesting event's `id`, on a `user.custom_tool_result` event. In this TypeScript beta SDK fragment, `event` comes from the session's stream and `linear` is a client holding the host's key. The call runs only for an allowed use of the `linear_graphql` custom tool.

```ts
if (
  event.type === 'agent.custom_tool_use' &&
  event.name === 'linear_graphql' &&
  event.evaluated_permission === 'allow'
) {
  const result = await linear.request(event.input.query, event.input.vars)
  await client.beta.sessions.events.send(session.id, {
    events: [{
      type: 'user.custom_tool_result',
      custom_tool_use_id: event.id,
      content: [{ type: 'text', text: JSON.stringify(result) }],
    }],
  })
}
```